The designer of a concert program notes app wants each reply to read like a timeline: a paragraph, a small marker where Claude searched the web, then more text. The current build puts all markers at the bottom.

Claude for Foundation Models, the beta Swift package for Claude in Apple's Foundation Models framework (OS 27 betas), preserves the order in each `Transcript.Response` entry. A server tool call, such as a web search run on Anthropic's infrastructure, occupies an empty text segment there. Test every segment with `claudeServerToolActivity(for:)` first; it returns `nil` for anything that isn't such a call.

```swift
for case .response(let entry) in session.transcript {
  for segment in entry.segments {
    if let activity = entry.claudeServerToolActivity(for: segment) {
      if case .webSearch(let search) = activity.content { print("Searched for \(search.query)") }
    } else if case .text(let text) = segment {
      print(text.content)
    }
  }
}
```

Checking for text first would treat the calls as blank text.